**Does turning off "Allow local MCP servers" stop every local server in Claude Desktop?**

*I always understood that one switch kills all local MCP servers. We flipped it, so we're done?*

One more step remains. An Enterprise plan owner who turns off "Allow local MCP servers" in Organization settings > Plugins > Connectors keeps the local MCP servers that users add themselves from starting. Desktop extensions are separate, and they can still run local servers. To stop those too, choose "Block all desktop extensions" in the same place. Both controls are in beta and need Claude Desktop 4.29.0 or later. They follow the account, so a personal account is unaffected, and a policy on a computer that sets the matching key wins on that computer.